`isolatePeerMachines` is a Claude Code setting for cross-session messaging, the feature that lets Claude send text from one of your sessions to another. When it is `true`, Claude Code asks for your explicit approval before a message that Claude sends with `SendMessage` leaves for a session beyond this machine:

```json
{
  "isolatePeerMachines": true
}
```

The approval request appears even in `bypassPermissions` mode, the mode that skips ordinary permission prompts. Sessions beyond this machine are cloud sessions and Remote Control sessions on another machine.